Jason Deniega, Product Manager at Quillit, stated the product's vision in Anthropic's case study: "Our vision is to simplify and accelerate research: to eliminate the time-consuming parts, so our clients can focus on finding nuances in their data." Quillit is a product developed by Civicom that uses Claude to support qualitative market researchers.